**`InternalServerError` covers a range of statuses**

`InternalServerError` is not limited to HTTP 500. The Anthropic Python, TypeScript and Ruby SDKs raise it for any Claude API response with a status of 500 or higher. The Java and PHP SDKs cover the same range with `InternalServerException`. In the C# SDK the class name states the range directly: `Anthropic5xxException`. Errors in this group count as retryable.